Code execution and file creation, the Claude feature that runs code to generate files, is enabled by default for new Claude Enterprise plan organizations, but its network access setting, Allow network egress, is off by default. Owners manage it in Organization settings > Capabilities. There they can disable the feature with the Code execution and file creation toggle, enable network access, and configure network access controls, including domain whitelisting.